**Can a cheaper model write my compaction summaries?**

*Our agent runs on Claude Opus 5.6 with threshold compaction turned on. Summarizing old turns seems like easy work. Which parameter hands that step to a smaller model?*

No such parameter exists. Threshold compaction, the Claude API beta feature that summarizes older context once input tokens reach a trigger, always writes the summary with the model named in your request. If the request says `model="claude-opus-5-6"`, Claude Opus 5.6 produces both the summary and the reply. The `compact_20260112` edit lets you adjust the trigger and supply custom `instructions`, but it offers no way to pick a different or cheaper summarizer. Budget for the summarization step as work done by your main model.